**Reading "Connection … is on hold" in your logs**

A log line beginning "Connection … is on hold." means a Linked billing customer's refresh token must stay unsent, since another send can end that customer's link. The text after it gives the cause, for example "The second refresh failed." or "The refresh succeeded, but the new tokens could not be saved." Other causes are no usable answer, two unanswered refreshes, `invalid_grant`, or a previously stored reason. Anthropic's Python refresh sample for Claude Platform OAuth (beta) raises this message as `RefreshOnHoldError`, whose docstring reads:

```python
"""The refresh token must not be sent again. Don't catch this to try again."""
```